A user who connected to a managed MCP server by clicking may later find the connection on another account, the one named by the organization's identity provider. Claude Desktop 20.24353.0 or later attempts this change following an app start, an app sign-in, or the opening of the connectors list, but not while the server is in use. A failed attempt leaves the user's own account connected and brings up a **Reconnect** option. The cause is the **Auto-connect with your identity provider** switch (`oauth.enterpriseManaged`) being on.